**Wiring up Zoom captions for a meeting and for its host**

Getting translated live transcription running takes three steps in the Zoom plugin's Windows Meeting SDK captions guide (anthropics/knowledge-work-plugins): set up the caption controller, inspect the available features, then start transcription. A host who wants to type captions turns on manual captions and grants the privilege to user ID 0, which means the current user. The guide places the first sequence in `onInMeeting` and the host's sequence in `onIsHost`, each calling the guide's own helper functions.

```cpp
void onInMeeting(IMeetingService* meetingService) {
    initializeCaptions(meetingService);
    checkTranscriptionFeatures();
    startLiveTranscription();
}

void onIsHost() {
    enableManualCaptions();
    assignCaptionPrivilege(0, true);
}
```